`ArtifactView`, found in `report/frontend/atoms.jsx`, is the component to edit when the prebuilt full report viewer of the claude-api skill's eval hill-climbing workflow does not cover an artifact that a Claude app's flow needs to show. After the edit, the viewer is rebuilt by running this script:

```sh
frontend/scripts/build.sh
```

The frontend sources are not extracted with the skill. The prebuilt viewer already renders `image`, `svg`, `html`, `pdf`, `json` and `text` attachments.